A car-dealership chat product has a failover rule: when one Claude workspace has trouble, requests move to a shared default workspace. One dealer group keeps its own bucket and key, and a developer asks whether the rule is harmless for that group, since the shared workspace accepts the requests.

It isn't harmless. Under Enterprise Frontier Safeguards (EFS) on Claude Platform, a workspace that isn't linked to the customer also accepts that customer's requests. It then applies its own key, bucket, and retention settings to the customer's data, so a successful response doesn't show that the dealer's bucket and key were used.

Once test requests have verified the dealer group's bucket, all of the group's requests should go through its linked workspace, with the group's user profile ID on every request. The developer should exclude this customer from the shared-workspace failover rule.